**Claude Agent SDK (Python): pip install on Windows**

The Python Claude Agent SDK installs with pip on Windows through three PowerShell commands, which create a virtual environment, activate it, and install the package:

```powershell
py -m venv .venv
.venv\Scripts\Activate.ps1
pip install claude-agent-sdk
```

PowerShell may block `Activate.ps1` with an execution policy error. In that case, run this command first:

```powershell
Set-ExecutionPolicy -Scope Process RemoteSigned
```